**Writing up a growing tool list: one finding, followed through the report**

Consider a build assistant on Claude Haiku 5.5 whose `tools` array gains entries whenever a plugin connects. Claude Haiku 5.5 has preserved thinking on the Claude API, so each `thinking` block is bound to the tool set that existed when it was produced, and the added entries break that binding.

The author of the migration report has freedom in tone and layout. Only the order of sections and the required table columns are prescribed, so the explanation of this finding can be one sentence or a full page. The row itself must fill all seven columns of "Causes found". The values below are illustrative, and the first cell takes the `pattern` found for the cause:

| Pattern | Site (file:line) | Traffic class | Deliberate? | Conversations affected | First-break turn | Reasoning lost (turns) |
|---|---|---|---|---|---|---|
| (pattern value) | plugins.py:88 | plugin sessions | no | 9 | 4 | 31 |

*ranked by reasoning lost*

Before drafting a fix, the author reviews two Claude Platform features that deal with tools. Mid-conversation system messages and tool changes offers `tool_addition` and `tool_removal`, beside `role: "system"` messages and `clear_at`. Defining a tool inside a message belongs to the same feature and requires the beta `inline-tools-2026-09-15`. The tool search tool is a separate feature, and it is where `defer_loading` and searching for tools are found.

Whatever fix results appears under "Changes" as its own numbered diff for this cause alone, tagged *proposed* with its expected effect until it has been applied and measured.